Removing the only bank still linked to Claude's Personal Finance has a permanent side effect: the dashboard resets, and your widgets, widget settings like budgets, and setup answers are deleted for good. This applies to the beta on Pro, Max and Ultra plans in the US. To disconnect a bank, whether it is the last or one of several, go to your linked accounts and find it; on iOS and Android, tap it to open it. The action is called "Unlink," and you select it twice, once to start and once more to confirm.